**Budget split advice from the Automations.app ads plugin: which skill, and what does it go on?**

That is ads-budget-allocation, one of the 18 read-only skills in the Ads Reporting & Optimization - Automations.app plugin in the Claude marketplace. It is meant for cases where budget allocation recommendations are the primary task. Its guidance to Claude is short: "Use mature, comparable economics and business conversion value." Two things therefore underpin a recommendation, namely economics that are both mature and comparable, and the value that conversions have for the business. The task named for this skill is recommending an allocation.